**Whole blocks in Resumable Messages**

Resumable Messages, the Claude API beta that spreads one turn over several requests, returns every block whole. When a block finishes during a resuming request, the version in `content` contains the output from all the requests that contributed to it, both before and after each pause. The client therefore has no two parts to join. A paused response may show the unfinished start in `incomplete_content`, but that copy is informational.